The roadmap for a bike-shop repair-ticket assistant includes an in-app "Billing" tab with a cost slider and a disconnect button, for shops that pay for their own Claude usage. Before building it, an engineer checks where those actions really take place.

With Linked billing, a beta feature on the Claude API, they happen on Anthropic's pages and not in the developer's product. Customers approve the app, set any spend cap for it and unlink it there. After linking, a shop changes the cap or unlinks the app on its Linked platforms page at https://platform.claude.com/keys/linked-platforms. The tab can shrink to a short explanation and a link to that page. The engineers still need to plan for what their app can't see, since these customer actions occur outside it.